Setting `max_tokens` on a Claude API request is how a developer places a hard ceiling on thinking costs. The value limits everything the request outputs: Claude's thinking and its response text are added together and counted against the same number. Because the two share that limit, the value has to be large enough to hold the reasoning and still leave space for the answer. If output reaches the cap, generation halts and the response reports:

```text
stop_reason: "max_tokens"
```